The `/matter-intake` skill in Anthropic's litigation-legal plugin (claude-for-legal repository) tells Claude to finish with a next-steps decision tree, a set of options defined under `## Outputs` in the plugin's CLAUDE.md. Claude is to customize the options to what the intake just produced. Five default branches exist: draft the X, escalate, get more facts, watch and wait, and something else. The skill calls them "a starting point, not a lock-in," and the lawyer picks the branch.